To map where a piece of Zoom video functionality sits in a Flutter app, the Zoom plugin's video-sdk skill divides the code into four layers. An event channel delivers events, domain helpers handle specific features, and a session object sits alongside user/session state models. The core platform wrapper is the remaining layer, consisting of `ZoomVideoSdk` and the platform channel. Together these four describe the Zoom Video SDK Flutter wrapper, as documented in the partner-built plugin within Anthropic's knowledge-work-plugins GitHub repository.